**Turning narration up on Claude Opus 5**

Narration from Claude Opus 5, meaning the progress updates it gives the user during agentic work, can be increased or given a different style through the prompt. The lever is the same one used to reduce narration, applied in the other direction: explicitly describe what updates should look like and provide examples. Positive examples of the communication style you want tend to be more effective than instructions about what not to do.